**Which control makes Claude think more or less?**

To adjust the depth of Claude's thinking on Claude 4.6 or a later model, change the effort. Code written for earlier generations handled thinking through extended thinking, and that code should be revised during migration. The mode it should move to is adaptive thinking, which is paired with effort in the Claude API. Leftover `budget_tokens` values need to go too if the target is Claude 4.7 or later, since those models answer that parameter with a 400 error.